**Decision guide: choosing a color or measurement in Canopy**

Canopy is the JIRA-like project management application specified in `prompts/canopy/BUILD_PLAN.md` of Anthropic's archived riv2025-long-horizon-coding-agent-demo repository. Its build plan assigns values by purpose.

**If the element is brand or interaction chrome,** pick a primary color. The nav bar takes Forest Green `#1B4332`, the main brand color. Calls to action, active states and links take Amber `#D4A373`. Hover states use Deep Teal `#2D6A4F`, and Sage `#52796F` serves as the secondary color.

**If it is the page or its main text,** avoid pure white and pure black. The page is warm off-white `#FAF9F6` and primary text is charcoal `#2D3748`. The dark theme's page background is `#1A1F2E`.

**If it marks an issue type or priority,** consult this table, noting that four colors serve both purposes:

| Color | Issue type | Priority |
|---|---|---|
| Purple `#9B59B6` | Epic | none |
| Terracotta `#BC6C25` | Bug | Highest |
| Amber `#E9C46A` | none | High |
| Green `#40916C` | Story | Medium |
| Blue `#2196F3` | Task | Low |
| Gray `#8896A6` | Sub-task | Lowest |

**If it needs a gap or padding,** work from the 4px base unit and the standard steps of 8px, 12px, 16px, 24px and 32px.

**If it has corners,** the border scale gives 4px as the small radius, 8px for cards and dropdowns, and 12px for modals. The border scale lists buttons under 4px, while the button styling itself gives 6px.

**If it is a button,** choose among primary, secondary, ghost, danger and disabled styles. The height is 36px by default, 32px for small and 40px for large.